An intern has written a tool that only looks people up, and his mentor asks him to declare in the registration that it changes nothing. MCP tools carry hints about their behavior in an `annotations` object, which the Node/TypeScript guide in Anthropic's mcp-builder skill says to provide explicitly. For its sample search tool, `example_search_users`, which only searches existing users and neither creates nor modifies them, the guide sets four hints:

```typescript
annotations: {
  readOnlyHint: true,
  destructiveHint: false,
  idempotentHint: true,
  openWorldHint: true
}
```

Three of the values are `true`: `readOnlyHint`, `idempotentHint` and `openWorldHint`. Only `destructiveHint` is `false`. The object sits in the config passed to `server.registerTool`, beside `title`, `description` and `inputSchema`. The guide is in the anthropics/skills repository and covers v1 of `@modelcontextprotocol/sdk`, for projects that already depend on that version.